**Tracking a token budget across contexts**

An application that implements compaction client-side can tell Claude's beta Messages API how much of a session-wide token budget is left. It sends the overall figure as `total`, which must be at least 1024, and the tokens left as `remaining`, which can go down to 0 and equals `total` when not provided. Tokens are currently the only supported budget type, so `type` is `"tokens"`. The object holding these fields is `output_config.task_budget`.

```json
{
  "output_config": {
    "task_budget": {"type": "tokens", "total": 1024}
  }
}
```